Dev's product specification has grown to many screens, and he has been faking section titles with bold text and scrolling past the parts he has finished. Real headings in Claude Docs fix both problems from the keyboard. On a Mac, Cmd+Option+1 through Cmd+Option+6 set heading 1 through heading 6, and Cmd+Option+0 returns a line to normal text. On Windows the keys are Ctrl+Alt+1 through Ctrl+Alt+6, and Ctrl+Alt+0. To fold a finished part out of view, he puts the cursor in its heading and presses Cmd+Option+Return (Ctrl+Alt+Enter on Windows), which collapses or expands that heading's section. This applies when the heading has something under it.